Until October 20, 2026, Claude Enterprise admins had to pick between two outcomes for a given person: an Owner's admin permissions, or control over which models, connectors, and features that person used. The cause was that Owners skip custom roles, so a custom role's limits did not reach anyone who was an Owner. Anthropic's answer to this trade-off is Owner access, a beta setting that gives a custom role an Owner's admin permissions.